**`memory` frontmatter field for Claude Code agents**

`memory` is a frontmatter field for agents, supported since Claude Code 2.1.33. It enables persistent memory for the agent, and that memory has one of three scopes: `user`, `project` or `local`. An agent whose memory should have project scope carries this line in its frontmatter:

```yaml
memory: project
```